**Q: I know pulling an old reminder out of `messages` costs me a cache miss. I can live with that. Is there any other downside on Claude Opus 5.6?**

There is a second cost. Removing the reminder is a history edit, so the Claude API prompt cache misses from that position onward, and on Claude Opus 5.6 every thinking block that comes after it is invalidated too. The same applies to Claude Opus 5.5, Claude Fable 5.1 and 5.2, Claude Mythos 5.1 and 5.2, Claude Sonnet 5.5 and 5.6, and Claude Haiku 5.5.

Leave injected reminders in place. If one should apply for only a single turn, send it as a `role: "system"` message with `clear_at: "next_user_message"` (beta `mid-conversation-system-clear-at-2026-08-21`), which stops rendering after that turn without any deletion.